**If an alert fires again after it was acknowledged, I'd expect the On-Call Kit to treat it as just a continuation of the original paging decision. Correct?**

Not correct. The paging-log template in Anthropic's On-Call Kit (anthropics/oncall-kit) treats a re-fire after acknowledgement as a new decision with a new entry. It is one of three partial escalation states that get their own lines in the Ladder field, the part of an entry that traces escalation. The template lists them as "ack-then-silence nudge, re-fire-after-ack (new decision, new entry), page-unconfirmed → fallback path." The other two cover the nudge when an acknowledgement is followed by silence, and a page that is unconfirmed and so goes to the fallback path.